`input_transformations` can be read from the very first event of a Claude Messages API stream, provided that the request sent the `thinking-binding-controls-2026-08-01` beta header. It is an array, and it sits on the `Message` object contained in `message_start`. That same object has empty `content` at this point in the stream.